**camelCase and PascalCase forms of the security fields**

`injection_location`, `allowed_domains`, `permission_policy` and `default_config.enabled` change spelling with the SDK language in Claude Managed Agents (beta). Java and PHP use camelCase: `injectionLocation`, `allowedDomains`, `permissionPolicy` and `defaultConfig.enabled`. C# and Go use PascalCase: `InjectionLocation`, `AllowedDomains`, `PermissionPolicy` and `DefaultConfig.Enabled`. In C# and Go, `networking` also becomes `Networking` and `budget` becomes `Budget`.